Denying the WebFetch tool in Claude Code blocks Claude's fetch tool, yet `curl` and `wget` can still reach any URL if Bash is allowed. Isolation at the operating-system level, covering the filesystem and the network and using an allowlist of domains, is what can narrow the hosts those commands contact, although it should not be treated as a security boundary. Claude Code calls this sandboxing, and managed settings control it through `sandbox.enabled` and `sandbox.network.allowedDomains`.